Code written for Claude Opus 5 or an older Claude Opus model faces two breaking Messages API rules when it moves to Claude Fable 5.2. Code from Claude Fable 5 or Claude Mythos 5 faces one, the ban on forcing a tool call through `tool_choice`, since those models already keep adaptive thinking on at all times. For code from Claude Opus 5.5, Claude Opus 5.6, Claude Fable 5.1, or Claude Mythos 5.1, neither rule is new. The two rules are always-on adaptive thinking and no forced tool use.